Rahul has a new laptop and a free weekend, and he wants to install everything up front before trying an agent demo he heard about from AWS re:Invent 2025.

The onboarding guide of Anthropic's riv2025-long-horizon-coding-agent-demo, an archived repository provided as-is for reference, lists five development prerequisites:

- AWS CLI configured with the `default` profile and access to an AWS account.
- Docker with `--platform linux/arm64` build support, or Rosetta on Apple Silicon.
- Node.js and npm, for CDK and infrastructure.
- The `gh` CLI, authenticated to GitHub.
- Python 3.12+.

Each maps to a part of the system. The container runtime is AWS Bedrock AgentCore on Graviton (ARM64), the infrastructure is AWS CDK in TypeScript, builds are triggered through GitHub issues, and the agent orchestration is written in Python.